Advisor models affect thread status in Claude Managed Agents (beta). For as long as a thread consults an advisor model, that thread stays `running`, and a message can wait for the advice to arrive. The advisor's own thread is outside the reach of async tools, which don't apply there. They also don't apply to the thread of an outcome evaluation.